A 10% buffer for urgent issues, quick wins and requests from other teams is the smallest share of a three-way capacity split. Another 20% goes to technical health (tech debt, reliability, performance, developer experience), and 70% goes to planned features, meaning roadmap items that advance strategic goals. This 70/20/10 allocation is called healthy for most product teams, with the ratios changed to fit team context, by the roadmap-update skill of the Product Management plugin in anthropics/knowledge-work-plugins.